A user may decide that some matter type no longer belongs in scope and ask to take it out of their litigation practice profile. Claude's instructed response is to leave the profile's sections in place, offer to tag the matter type `[Not currently handled]`, and describe how intake routing will change. This no-deletion guardrail comes from `/litigation-legal:customize`, a skill in the litigation-legal plugin of Anthropic's claude-for-legal GitHub repository.